**Finding and adding a plugin in Claude**

Adding a plugin to Claude ends with choosing one on the Discover tab and clicking "Add." Discover is reached from the Plugins tab, and people who built their own plugin file can also upload it. The route in depends on the interface. A message box offering "Chat" and "Cowork" means Cowork users pick the "Cowork" tab before anything else, while the new Claude experience needs no such step. The starting point in both cases is Customize, the home of skills, connectors, and plugins, found in the left sidebar or at claude.ai/customize on the web.